**Answer buttons in Claude Tag for Slack**

Answer buttons were added to Claude Tag in the Claude Code 2.1.359 release of January 5, 2027. They appear on some of Claude's questions in Slack, not all of them. You can pick one of the offered answers. You can also choose Other, and Claude then asks what you'd like instead.